No effort setting lets a Claude API request turn thinking off on Claude Opus 5.5, Claude Opus 5.6 or Claude Sonnet 5.6. An attempt with `thinking` set to `{"type": "disabled"}` fails with a 400 error whatever the value of `output_config.effort`. A fixed thinking budget (`budget_tokens`) is refused the same way. These three models always think, so two forms of the request remain and they mean the same thing: leave `thinking` out, or pass `{"type": "adaptive"}`.